Ming Guzman sells industrial packaging for a small firm where nothing has been linked to Claude yet. A forecast is due tomorrow, and all Ming has is a spreadsheet exported from the pipeline and some typed notes from last week's calls.

That is enough to use Anthropic's sales plugin, from the knowledge-work-plugins repository on GitHub. Every skill in the plugin also runs with no connectors set up. Ming can upload the export or paste the notes, and the skill works from that material. The plugin's README gives a pipeline export, a transcript and a list of accounts as examples of files to upload. The plugin installs with these two commands:

```bash
claude plugin marketplace add anthropics/knowledge-work-plugins
claude plugin install sales@knowledge-work-plugins
```